# Decision guide: matching shell tools in a Claude Code hook

Claude Code has two tools that execute shell commands, `Bash` and `PowerShell`. A `PreToolUse` hook, which runs before a tool call is processed, matches on tool names, so the choice of name decides whether the hook fires.

| Where Claude Code runs | What happens | Result of matching only `Bash` |
| :- | :- | :- |
| Windows with the PowerShell tool enabled | PowerShell is the primary shell, and shell commands are routed through it | Commands sent through PowerShell are missed |
| Windows without Git Bash | The PowerShell tool turns on automatically, and no Bash tool is registered | The hook never fires |

For any hook that inspects shell commands, the match to use is `Bash|PowerShell`, which covers both tools.

**Is a second parser needed for the input?** No. The `tool_input` fields are the same for both tools:

- `command`, a string such as `"npm test"` for Bash or `"Get-ChildItem -Recurse"` for PowerShell
- `description`, an optional string that says what the command does
- `timeout`, an optional number of milliseconds, such as `120000`
- `run_in_background`, a boolean

For Bash, a `timeout` over the maximum is reduced to the maximum instead of being refused.

**How does the hook tell the shells apart?** Every `PreToolUse` event carries `tool_name`, `tool_input` and `tool_use_id` alongside the common input fields. Branch on `tool_name` when a check depends on shell syntax:

```python
import json, sys

event = json.load(sys.stdin)
command = event["tool_input"]["command"]
is_powershell = event["tool_name"] == "PowerShell"
```

Matching further tools requires more branches, because `tool_input` differs by tool.